Each time Claude asks to use his photo editor, a freelance designer clicks **Deny**, and he is tired of repeating the answer. He uses computer use in the Claude Desktop Code tab, the feature that lets Claude open apps and control the screen on macOS and Windows. It comes with Pro, Max, and Ultra plans and is in public beta for Team and Enterprise.

The **Denied apps** option replaces his manual refusals. It is in the **Computer use** section under **Settings > Capabilities**, the same place where the feature is turned on. Once he adds the editor there, it is rejected with no prompt, and Claude can't interact with it directly. The block has a limit: actions that Claude takes in an allowed app may still affect a denied app indirectly.